`/*__EXT_APPS_BUNDLE__*/` is the single placeholder in each MCP app widget template of the `build-mcp-app` skill, from the `mcp-server-dev` plugin. The widget is otherwise static HTML. When the MCP server starts, it replaces the placeholder with the `@modelcontextprotocol/ext-apps/app-with-deps` bundle, which has been rewritten to expose `globalThis.ExtApps`. The widget's script then reads the `App` class from that global:

```html
<script type="module">
/*__EXT_APPS_BUNDLE__*/
const { App } = globalThis.ExtApps;
```